# Design note: how Chat, Cowork and Code sessions changed in Claude Desktop v1.52386.0

Claude Desktop v1.52386.0 (2026-09-10) touched three points in a session's life: how it starts, how it takes input, and when it is deleted.

**Start.** On third-party (3P) inference deployments, the app had always opened Cowork first. The release made launch open the home composer on whichever of Chat or Cowork was used last. Hooks from organization plugins, which ran in Cowork, began running in Chat too, so plugin authors should expect them on both surfaces.

**Input.** As a general change, a message sent during a reply began waiting in the conversation with the look of a sent message. Two controls cut a reply short. Send now, offered on the first waiting message, stops the current reply and sends that message next. Cmd/Ctrl+Enter sends the new message right away and interrupts the turn.

**Deletion.** Retention on 3P deployments was made per surface and optional:

| Setting | Surface |
|---|---|
| `chatSessionRetentionDays` | Chat |
| `coworkSessionRetentionDays` | Cowork |
| `codeSessionRetentionDays` | Code |

Each accepts 1 to 3650 days, counted as time without activity, after which idle sessions and their files are deleted from the device. An unset value deletes nothing. Projects, Spaces and memory remain, and a Code session's uncommitted work stays on disk. A fourth setting, `sessionRetentionHold`, acts as a legal hold: it suspends all automatic deletion for the users it is set for.